**Adalat AI beyond India: which countries?**

Ghana, Kenya, and Zambia. Anthropic's customer case study of Adalat AI, the legal-tech nonprofit that launched India's first AI-powered national case information helpline on WhatsApp using the Claude API, reported that the team was already in conversations about expanding to those three countries. These were discussions at the time of the case study; it did not describe a launch in any of them. The direction fits how the organization describes its work, which is building justice technology for courts across India and the Global South.